**Q: Someone sketched a Claude Managed Agents workflow for me as "three readers, then one reconciler." Is every workflow locked to that two-phase layout?**

No, that sketch is one example. In it, a first phase named "Read the contracts" has three agents reading contracts at the same time, which is called fanning out. The workflow program collects their results and passes them to a single agent in a second phase named "Reconcile the findings." Fanning out and then consolidating is a typical pattern, but the layout isn't fixed. The session's agent writes each workflow for the work you describe, so every workflow has its own phases (named stages of the run) and its own agents. Workflow runs in Claude Managed Agents are a beta feature.